**Q: My terminal started dinging after I turned on screen reader mode in Claude Code. What triggers it, and where do I turn it off?**

In screen reader mode, Claude Code rings the terminal bell when it needs your attention, so you don't have to keep checking the transcript. It rings in three cases: when Claude finishes a reply, when a prompt or dialog such as a permission prompt needs your answer, and when a tool that ran longer than 5 seconds finishes. The sound is your terminal's standard alert, so you silence it by changing the bell setting in your terminal application.